# Design Note: Why MCP Chose `-32602` Over a Custom "Resource Not Found" Code

**Context.** Model Context Protocol (MCP) servers signal failures with JSON-RPC error codes. When proposal SEP-2164 was created on 2026-01-28, the MCP specification recommended `-32002` for a missing resource, and several MCP SDKs used it under the custom name RESOURCE_NOT_FOUND. The proposal, now Final, swapped that recommendation for `-32602` (Invalid Params) so that MCP would align with the JSON-RPC standard.

**The case for `-32602`.** JSON-RPC already defines `-32602` as its code for invalid parameters. A client that supplies a URI corresponding to no resource has, semantically, supplied an invalid parameter, so the existing meaning fits. The MCP TypeScript SDK was already returning `-32602` in this situation, which meant the choice matched behavior that existed in practice.

**The case against `-32002`.** The JSON-RPC spec describes codes from `-32000` to `-32099` as "reserved for implementation-defined server errors". A condition that the MCP protocol itself defines is protocol-level semantics, and this range is not intended for that. Since `-32002` lies within the range, the proposal rejected it.

**The case against any protocol-defined custom code.** A code defined by MCP alone would require every client to be updated before it could recognize the number. By contrast, `-32602` carries the right meaning already and is universally understood by JSON-RPC libraries.

**Standing.** This reasoning belongs to the design as accepted. For binding requirements, the current MCP specification and its changelog take precedence over the proposal.